On the Messages API, Claude Fable 5.2 uses `high` as its default effort. Anthropic's SWE-bench Pro coding figures for the model rest on two runs in total, one at that default and one at `low`. The `high` score includes an unusual failure: a safety monitor in the evaluation environment halted one attempt before it finished. The changes made up to that point passed the tests, yet the attempt is scored as failed. Leaving that attempt out would put `high` at 96.5%.